Kwame keeps local copies of his law school clinic's onboarding notes on his laptop and wants to tell whether each copy still matches the stored one, without reading them side by side.

Those notes are `anthropic_beta_memory` resources in the Anthropic Terraform provider, each a text document in a memory store. The resource exposes a read-only `content_sha256` attribute: the SHA-256 digest of the UTF-8 `content` bytes, written as 64 lowercase hexadecimal characters. The server applies no normalization to the content before hashing. Kwame can therefore hash the UTF-8 bytes of his local file with SHA-256, write the result in lowercase hex, and compare it with the attribute; a mismatch means his copy is stale. The same locally computed value can also serve as the `content_sha256` precondition on an update.